The `redirect_uri` in Claude's authorization request is where your connector's authorization server sends the browser to finish sign-up with Claude (beta). The redirect carries your authorization code and Claude's `state`, and you make it only when the request was saved less than 30 minutes ago. Status codes matter here: any redirect after the permission form uses 302 or 303. Avoid 307, which sends the form's contents to the client.